**Which coordinates a zoom request uses in the Claude Messages API**

Four numbers, no more and no fewer, define the area that the Claude computer toolset captures when it takes a screenshot of a rectangular region. They are read as (x0, y0, x1, y1) and measured in the coordinate space of the full screenshot, not in the display's physical pixels. In the Claude Messages API these numbers go in the `region` array of the `zoom` action, declared as follows:

```
region: array of number
minItems: 4, maxItems: 4
```